**Our self-hosted sandbox worker on Claude Models on Google Cloud (Anthropic managed) can poll and acknowledge work just fine. Isn't `environments.processWork` everything it needs?**

No. That Google Cloud IAM permission covers handling work items: polling, acknowledging, sending heartbeats, stopping and updating. Running the session takes further permissions, because the worker calls routes on other resources. Three examples:

- `sessions.get` lets it read the session and the session's events.
- `sessions.update` lets it send tool results.
- `skills.get` lets it download the agent's skills.

Treat those three as examples rather than a complete list. Each API route checks its own permission, and a missing one produces an HTTP 403 error from Google Cloud. The predefined roles `roles/claude.user` and `roles/claude.admin` each include every permission that a worker needs.